**Q: "Envelope encryption" came up in a design review of Anthropic's CMEK and I nodded along. How many keys are involved, and who holds which?**

There are two layers. The inner layer is the data keys, which live at Anthropic and do the actual encrypting and decrypting of your stored data. The outer layer is your own key, the customer-managed encryption key (CMEK), which lives in your key management service (KMS).

Your key's job is to encrypt the data keys, which is called wrapping, and to unwrap them again. To write or read data, Anthropic asks your KMS to wrap or unwrap a data key. So your key protects the data keys, and the data keys protect the data.